**Q: The Clinical Trial Forecast setup has me paste custom instructions into a Claude Science project. What are those telling Claude to do?**

In that project, the note from Anthropic's Clinical Trial Forecast README makes Claude hand every helper step from the skill's workflow script to a sub-agent, have sub-agents use absolute file paths only, stop only its own processes by PID (process ID), and proceed without questions. A first message starting "HOW THIS STEP IS RUN HERE" marks an agent as a helper. The full text:

```
This project runs the clinical-trial-forecast skill.
If your first message begins "HOW THIS STEP IS RUN HERE", you are a helper (a sub-agent): do what that message says and skip the rest of this note.
- Every helper the skill's workflow script hands you is done by a sub-agent, never by you. Treat the loop in SKILL.md part B, step 6, as the task itself.
- Sub-agents reach files by absolute path only.
- Stop only processes you started, by their PID. Never use pkill -f or killall.
- Do not ask me questions. Go straight through the skill's phases.
```